Auto-complete and in-editor documentation for Claude API calls come from the typed requests and responses of the Anthropic Python SDK. What you receive is a Pydantic model, and the nested parameters that you send are `TypedDict`s. Catching bugs earlier by seeing type errors takes one more step in VS Code: change the setting named `python.analysis.typeCheckingMode` so that its value is `basic`.